**Keeping users out of accounts where nothing migrates**

Nothing migrates from the cloud provider when a Claude Desktop user signs in with a personal account or another organization. An administrator can block such accounts by reusing the ID from `importThirdPartyHistoryIntoOrgUUID` in the optional key `forceLoginOrgUUID`. In a macOS custom settings payload for `com.anthropic.claudefordesktop`, it looks like this:

```xml
<key>forceLoginOrgUUID</key>
<string>YOUR-ORGANIZATION-UUID</string>
```

Organizations that retain their cloud provider keys alongside Claude Enterprise, and whose users click **Sign in with Claude Console**, also add every permitted Claude Console organization's ID to `forceLoginOrgUUID`.